**`ZoomVideoSDKErrors`: session errors (Zoom Video SDK for Linux)**

`ZoomVideoSDKErrors` is the enum that the Zoom Video SDK for Linux uses for result codes, and its session errors occupy the 3000+ range. The Zoom plugin's API reference in anthropics/knowledge-work-plugins lists eleven of them, from `Session_Join_Failed` at 3001 to `Session_Invalid_Param` at 3011. Two of the codes concern passwords: 3008 and 3009.

```cpp
// Session errors (3000+)
ZoomVideoSDKErrors_Session_Join_Failed = 3001,
ZoomVideoSDKErrors_Session_No_Rights = 3002,
ZoomVideoSDKErrors_Session_Already_In_Progress = 3003,
ZoomVideoSDKErrors_Session_Dont_Support_SessionType = 3004,
ZoomVideoSDKErrors_Session_Reconnecting = 3005,
ZoomVideoSDKErrors_Session_Disconnecting = 3006,
ZoomVideoSDKErrors_Session_Not_Started = 3007,
ZoomVideoSDKErrors_Session_Need_Password = 3008,
ZoomVideoSDKErrors_Session_Password_Wrong = 3009,
ZoomVideoSDKErrors_Session_Remote_DB_Error = 3010,
ZoomVideoSDKErrors_Session_Invalid_Param = 3011,
```